**The JWT header of a workload authorization grant**

The header of a Claude Managed Agents workload authorization grant decodes to three fields:

```json
{
  "alg": "ES256",
  "typ": "oauth-wag+jwt",
  "kid": "key-..."
}
```

`alg` names the signing algorithm, currently `ES256`. `typ` marks the token type, and `kid` identifies the issuer's signing key. The grant is a short-lived JWT that Anthropic sends to an OAuth authorization server to identify an agent and its organization. The feature is in beta and available by request.